`claude://code` is the link that opens the Code tab of the Claude mobile app, on iOS or Android, and shows the session list, where Claude Code sessions are listed. Third-party apps, shortcuts and web pages can all use it. Like the other Code links under the `claude://` URL scheme, it requires Claude Code access on the account and won't work without it.

```
claude://code
```